An earlier summary gets folded into the next one, so it never needs to be kept alongside it. After a second summarization, the application discards the first signed block and the messages that followed it in that request, and opens each later request with the new block alone. The new summary covers the prior summary plus those later messages. No special setting is involved: the application sends `"compaction": {"type": "summarize"}` again, which is the ordinary request of on-demand compaction in the Claude API, with the `compact-2026-09-04` beta header.